Shashi Upadhyay is President of Product, Engineering and AI at Zendesk. In Anthropic's Zendesk case study, Upadhyay said: "The era of generic, one-size-fits-all AI agents is over. The best agents are specialists: deeply grounded in the work, the industry, and the business they serve." Of Zendesk's own product, Upadhyay added: "Our custom agents powered by Claude are taking on more complex work, earning trust, and driving more measurable impact for our customers."